`aws-external-anthropic` recurs in four identifiers on Claude Platform on AWS, each a distinct string with its own job:

| String | Role |
| --- | --- |
| `aws-external-anthropic` | SigV4 service name |
| `aws-external-anthropic.{region}.api.aws` | Base URL hostname and private DNS name |
| `com.amazonaws.{region}.aws-external-anthropic` | AWS PrivateLink endpoint service name |
| `aws-external-anthropic.amazonaws.com` | Service principal in key policies for customer-managed encryption keys (CMEK) |